**Picking up a nested folder's skills without restarting**

A project can keep skills, commands and subagents in a nested folder, and a developer may need them partway through a Claude Code session. On v2.1.257 or later, one command brings them in until the session ends. The list of working directories stays unchanged, provided the folder sits under the session's primary working directory. The command is `/add-dir`, given the nested folder's path.

```text
/add-dir services/billing
```